**Starting in Claude Code before the idea is worked out**

A half-formed feature idea does not need to be fully planned before prompting Claude Code. Claude can draw out the missing decisions through multiple-choice questions and keep asking until there is enough for a written spec. With rate limiting, that could cover limits per user or per key, the handling of excess requests, and the scope boundary. To get this behavior, ask Claude to interview you:

```text
I want to add rate limiting to the public API but haven't thought it through yet. Interview me until you could write the spec, then write it to SPEC.md.
```